Adoption by 95% of employees, 51% of them daily, is the figure Anthropic's case study reported for an internal assistant at the fund administrator Alter Domus. Staff turn to it for policy, reconciliation and process questions, for drafting and reviewing documents, and for searching trusted company knowledge. It works on their own documents, stays within the guardrails of the company's AI platform and is open to every employee. The assistant, built with Claude, is named DomusAI.